An internal dashboard built by Chidi, a data engineer, groups newly created Claude API keys by workspace. It crashes on some records because he assumed that every key has a workspace.

In the Claude Compliance API feed (`GET /v1/compliance/activities`), the `scope` field of a `platform_api_key_created` activity tells where the key belongs, and it takes one of two shapes. A key in one workspace looks like this, with the workspace ID filled in even for the organization's default workspace:

```json
{"type": "workspace", "workspace_id": "wrkspc_..."}
```

An identity-linked key (one that acts as a user or service account) with no workspace belongs to the whole organization:

```json
{"type": "organization"}
```

Chidi's code needs a third branch too: `scope` may be absent on activities recorded before the field was introduced.